Managing the credentials that a Claude Tag Bundle holds takes five operations: listing them, creating one, getting one, updating one and deleting one. Anthropic's beta organization API groups these as the Claude Tag Bundle Credentials endpoints. Listing and creating use `/v1/organizations/claude_tag/bundles/{bundle_id}/credentials` itself, while getting, updating and deleting add `/{credential_id}` to that path.